**My seeding script for a Managed Agents memory store worked once, then failed with a 409 on the second run. I assumed `memories.create` would just overwrite the file. What happened?**

`memories.create` does not overwrite. In Claude Managed Agents memory stores (public beta), it creates a memory, meaning one text file, at the `path` you supply. When that path is already occupied, the call returns `409` with `memory_path_conflict_error`. Running this Python call twice against the same store triggers the error:

```python
client.beta.memory_stores.memories.create(
    store.id,
    path="/formatting_standards.md",
    content="Dates are ISO-8601.",
)
```

The error includes `conflicting_memory_id`, the ID of the memory already at that path. To change the existing file, pass that ID to `memories.update`, which addresses a memory by its `mem_...` ID and can change its `content`.